**`sessions.create()` and `sessions.events.stream()`**

`client.beta.sessions.create()` creates a session in Claude Managed Agents (beta), and `client.beta.sessions.events.stream()` streams that session's events. The two calls replace a hand-written agent loop. Over HTTP they are `POST /v1/sessions` and `GET /v1/sessions/{session_id}/events/stream`. The Python example assumes `client = Anthropic()` and an `agent` and `environment` created earlier.

```python
session = client.beta.sessions.create(
    agent={"type": "agent", "id": agent.id, "version": agent.version},
    environment_id=environment.id,
)

with client.beta.sessions.events.stream(session.id) as stream:
    client.beta.sessions.events.send(
        session.id,
        events=[
            {
                "type": "user.message",
                "content": [{"type": "text", "text": "What's the weather in Tokyo?"}],
            }
        ],
    )
    for event in stream:
        if event.type == "session.status_idle":
            if event.stop_reason and event.stop_reason.type == "end_turn":
                break
```